**Why a Claude Code slash command suggestion is sometimes listed but not selected**

A suggestion can appear in Claude Code's `/` menu without being marked as the one that `Enter` runs. In v2.1.236 or later, Claude Code marks the top entry on one condition: your typed letters must line up with a command's name or alias, starting either at its beginning or at an inner word, with `:`, `_`, and `-` disregarded. Text that is merely close, such as a typo, fails that test. The mark that a qualifying match earns is the menu's highlight.